To learn which scopes a Claude Compliance API key holds after a scope rejection, there is no need to visit claude.ai or the Claude Console, because the error message spells them out. The scopes on the key sent in `x-api-key` follow `Got:`. A read endpoint then gives its alternatives after `Needed one of:`, any one being enough, while a delete endpoint gives its required scope after `Needed:`. This format belongs to the 403 Forbidden `permission_error` returned for a valid key with insufficient scope.

```json
{
  "error": {
    "type": "permission_error",
    "message": "Missing required scopes. Got: ['read:compliance_activities'] Needed one of: ['read:compliance_user_data', 'read:org_audit']"
  }
}
```